**Telling whether a streamed MCP event fits its schema**

Event payloads from an MCP server are untrusted data, and the experimental `mcpdo` client shows them as JSON only. It also labels each one against the event type's schema as `valid`, `unchecked`, or `invalid`, the last accompanied by a `payloadError`. That validation comes from the subscription engine shared with the MCP Inspector TUI and web client, which also reconnects from the last cursor and removes duplicates by `eventId`. The labels appear on the `event` lines of `mcpdo events/stream`, available on 2026-07-28-or-later connections whose server advertises the Events extension:

```bash
mcpdo @my-server events/stream incident.created
```